**Q: New to Claude Platform here. My app turns support emails into database rows with fixed columns. Right now I describe the format in the prompt and hope for the best. Is there something more solid, and is it still experimental?**

The feature you want is structured outputs, and its status is stable. You write a JSON schema that describes the fields you need, such as `name`, `email` and `plan_interest`, and send it with your request to the Claude API. Claude's response then follows that schema. The schema goes in the request's `output_config.format` field.

Structured outputs need a supported model, such as `claude-opus-5-6` or `claude-sonnet-5-6`. Two preparation rules apply to a schema sent as plain JSON: every object needs `additionalProperties` set to `false`, and unsupported JSON Schema features must be removed because they return a 400 error.